**Update a Memory Store on Claude Platform on AWS (beta)**

On Claude Platform on AWS, the beta Update a Memory Store endpoint edits a memory store, a named container for agent memories, through the regional host `aws-external-anthropic.$AWS_REGION.api.aws`. The curl call uses `--aws-sigv4` with AWS credentials, sends a session token and names the workspace in `anthropic-workspace-id`.

```bash
curl https://aws-external-anthropic.$AWS_REGION.api.aws/v1/memory_stores/$MEMORY_STORE_ID \
    -H 'Content-Type: application/json' \
    -H 'anthropic-version: 2026-10-21' \
    -H 'anthropic-beta: agent-memory-2026-07-22' \
    --aws-sigv4 "aws:amz:$AWS_REGION:aws-external-anthropic" \
    --user "$AWS_ACCESS_KEY_ID:$AWS_SECRET_ACCESS_KEY" \
    -H "x-amz-security-token: $AWS_SESSION_TOKEN" \
    -H "anthropic-workspace-id: $ANTHROPIC_AWS_WORKSPACE_ID" \
    -d '{}'
```